A student running a game server on a Linux box tries to add Claude Code alongside it, and the install dies. He wonders how much memory he has to clear before trying again. The install script answers in the message it prints after an out-of-memory kill on Linux:

```text
Installation was killed before it could finish (exit code 137). This usually means the system ran out of memory.
Claude Code needs roughly 512MB of free memory to install. Free up memory, then run this script again.
```

His target is about 512MB of free memory at install time. He can stop the game server and other processes until that much is available, then rerun `curl -fsSL https://claude.ai/install.sh | bash`. The 512MB figure concerns the install step; Claude Code itself requires at least 4 GB of RAM.